"Can't reach" can appear on the card of a custom widget in Claude for iOS when the widget uses a connector (a connected app) that the user added. The fix is to give that connector a short, plain name and try again. A separate limit concerns websites: some widgets can't use sites that need a key. Custom widgets are in beta on Pro, Max, and Ultra plans.